Owner approval does not loosen when a campaign starts using a tool outside the tested list. Anthropic's Small Business plugin requires explicit owner approval at every step of the canva-creator skill, and those same approval gates cover any tool that was connected later. After the `build-connector` skill has established the connection to an unlisted tool, canva-creator treats that tool as one more optional connector.